A developer building a language-tutoring app prototypes her lesson prompts by chatting with Claude Fable 5.1 on claude.ai. She wonders what standing instructions the model has been given there, and she has been asking it to recite them so she can paste the answers into her notes.

She can read the published text instead. Anthropic posts the system prompt, meaning the set of instructions that frames a conversation, that Claude Fable 5.1 uses on claude.ai and in the Claude apps. It sits in the Claude Platform release notes at https://platform.claude.com/docs/en/release-notes/system-prompts/claude-fable-5-1.

The address ends in `claude-fable-5-1`, so the page concerns that model version. Its stated scope is claude.ai and the Claude apps, which matches the place where she runs her experiments.